**Q: We're fine with retention. What do I switch on so Claude Code can use Opus 5.6 on Bedrock?**

Enable the Amazon Bedrock data retention mode called `aws_review`. You do this per AWS Region, so turn it on in every Region where you use Claude Code with Claude Opus 5.6. Know what you are agreeing to first: under `aws_review`, your prompts and responses are retained, and AWS is able to review them.

AWS GovCloud (US) is the exception. The `aws_review` step isn't the route there, because separate guidance covers who can use Opus 5.6 in GovCloud (US), and you should check that instead.